**Q: One whole team suddenly can't get into our Claude Enterprise org. Everyone else is fine. We use SCIM group mappings. Ideas?**

Check whether someone renamed that team's group in your identity provider (IdP). With SCIM provisioning, a group whose IdP name no longer matches the name configured in Claude.ai costs its members their access to the organization. The lockout lasts until the group mappings are updated.

A mismatch affects the members of the renamed group, which fits a single team being shut out. A reached organization-level spend limit looks different, since that removes access for every account. If a rename is the cause, re-sync from Organization settings → Organization and access → User provisioning → SCIM directory sync → Sync and update the mappings to match the IdP.